**Q: So once I log in to BiggerPockets from Claude, I get everything, right? I was hoping to run a flip analysis tonight.**

Not necessarily, because access depends on your membership. You connect the BiggerPockets plugin for Claude by signing in with your BiggerPockets account. After that, content search across forum discussions and blog articles works for all members. The deal calculators, including the fix-and-flip calculator you would want, need BiggerPockets Pro or an active free Pro trial. With either of those you can run your flip analysis. With neither, you have content search but not the calculators.